**Will enabling Skill scanning check the Skills we already have?**

*We have dozens of custom Skills in claude.ai today. If I flip on Plugin security scanning, does it sweep the backlog? Anything else it skips?*

There is no sweep of the backlog. In Claude Enterprise, Skill content scanning doesn't apply to Skills that were in the organization already when the setting was turned on. It applies to Skills that members upload or edit afterward in claude.ai or Claude Cowork.

Scanning also doesn't apply to organizations with certain data handling configurations. Examples are customer-managed encryption keys (CMEK), zero data retention (ZDR) and HIPAA readiness. For Skills that scanning doesn't reach, vetting comes from the manual review checklist, which should be completed for every Skill before deployment anyway.